**What the tool runner handles and what the caller writes**

The Anthropic Python SDK's beta `client.beta.messages.tool_runner` automates much of a tool-use loop with Claude, but some jobs remain with the calling code. This guide reflects the Claude Cookbook zoom-tool notebook, published November 22, 2025.

| Need | Who does it | How |
|---|---|---|
| Route a call to the right one of several tools | Runner | It dispatches by name. A second tool is another function decorated with `@beta_tool` and added to `tools`. |
| See the tool result before it is sent | Runner supplies it | `runner.generate_tool_call_response()` returns the next `tool_result` message. |
| Tell failed calls from successful ones | Caller | Test `isinstance(tool_result["content"], list)`. |
| Continue a paused turn | Caller | Wrap the runner in a bounded loop. |

Peeking at results is safe because the runner caches the response and reuses it, which means the tool is not executed again. The shape of each result varies, though: an errored call has a plain string as `content` where a successful zoom has a list of blocks, so the notebook checks the type before displaying images.

Paused turns need more code. The Claude API may pause a very long turn server-side and report `stop_reason == "pause_turn"`. As of the notebook's date the runner did not yet resume these, so the caller replays the transcript and continues. The notebook bounds the re-entries with `range(5)`; it also iterates over each runner's messages before `until_done()`, a step omitted here:

```python
for _reentry in range(5):
    runner = client.beta.messages.tool_runner(
        model=model,
        max_tokens=8192,
        tools=[zoom],
        messages=messages,
        max_iterations=20,
    )
    final = runner.until_done()
    if final.stop_reason != "pause_turn":
        break
    snapshot = {}
    runner.set_messages_params(lambda params, _out=snapshot: (_out.update(params), params)[1])
    messages = [*snapshot["messages"], {"role": "assistant", "content": final.content}]
```